**Rejecting out-of-range arguments before a Ruby MCP tool runs**

A latitude of -120 never reaches the `call` method of the `get_forecast` tool in the Ruby weather server for the Model Context Protocol (MCP). The MCP Ruby SDK turns such a call away first, because the value violates a limit the tool declared. Clients can also see those limits, since they are included in the schema they receive. The place to declare them is the tool's `input_schema`:

```ruby
input_schema(
  properties: {
    latitude: {
      type: "number",
      minimum: -90,
      maximum: 90,
      description: "Latitude of the location"
    },
    longitude: {
      type: "number",
      minimum: -180,
      maximum: 180,
      description: "Longitude of the location"
    }
  },
  required: ["latitude", "longitude"]
)
```